For anyone who installed Claude Code with Homebrew, the release channel depends on the cask. Stable releases come from the `claude-code` cask, and the most recent releases come from `claude-code@latest`. Updating is handed to `brew upgrade`, which `claude update` defers to on these installs. As a result, such an install pays no attention to the settings key that picks the channel elsewhere, `autoUpdatesChannel`.